`before_id` is the cursor parameter for moving forward in time through the Compliance API's Activity Feed, which lists activities newest first. A client catches up by requesting page after page with `before_id` and checking `has_more` on each response. When `has_more` is `false`, the client has reached the present. The `first_id` of that last response becomes the new cursor for the next incremental read.